Open data from Destatis, Handelsregister, Companies House, OpenPLZ, Nominatim, NINA and Deutsche Bahn can be reached by Claude through ready-made connectors. Messaging and social services have their own set, covering Discord, LINE, Pinterest, Reddit, Telegram and WhatsApp Business. Both categories appear on the Claude marketplace listing of AnythingMCP, a plugin that gives Claude tools for business APIs with no connector for the user to write.